A wedding planner's seating-and-schedule assistant runs on Azure App Service. Its sole developer wants the app to be known to Azure under an identity of its own, so that it can ask for a token to trade for Claude access.

That is a managed identity, the route that Workload Identity Federation with Microsoft Entra ID uses on App Service, Functions, Container Apps, VMs and VM Scale Sets. In the Azure portal, the developer opens the resource, goes to **Identity**, and either turns on **System assigned** or attaches a user-assigned identity. This requires an Azure subscription with permission to assign managed identities.

Once the identity is attached, the platform exposes a local token endpoint. The app requests an Entra-issued JSON Web Token there and exchanges it with Anthropic for a Claude API access token. The developer should also note the identity's **Object (principal) ID**, which the Anthropic federation rule matches.